**Worked example: one calendar row becomes a scheduled Instagram post**

Suppose a candle shop owner on Central Daylight Time, with HubSpot Marketing Hub Professional, asks Claude on July 10, 2026 to stage a content calendar written in June. Claude is following the social-content-engine skill from Anthropic's Small Business plugin.

Calendars made weeks earlier go stale without warning, so Claude first holds each time against the current moment. One Instagram row is dated July 8. Claude asks, "The Jul 8 post date has already passed. Skip it or move it?" The owner moves it to July 15 and names no hour, so the skill's default applies: noon in the owner's timezone. The `scheduledAt` field takes an ISO 8601 value that includes the timezone offset and lies in the future relative to the API call.

Next comes the image. The link on the row turns out to be an autofill response thumbnail. Those expire within minutes and attach as broken images, so Claude uses a permanent export URL instead; a Canva export URL works.

The word "Instagram" cannot serve as `channelId`, which expects the HubSpot Social account ID. Claude calls `GET /marketing/v3/social/channels`, finds the entry whose `type` is `INSTAGRAM` (the other types are `FACEBOOK`, `TWITTER` and `LINKEDIN`) and copies its `id`.

With the caption under the 2,000-character maximum, the row becomes a single request:

```
POST /marketing/v3/social/posts
{
  "campaignId": "<campaign_id>",
  "channelId":  "<hubspot_channel_id>",
  "content": {
    "body": "<approved caption text>"
  },
  "scheduledAt": "2026-07-15T12:00:00-05:00",
  "attachments": [
    {
      "url": "<canva_export_png_url>"
    }
  ],
  "status": "SCHEDULED"
}
```

Every remaining row gets its own call, each with `status` set to `"SCHEDULED"`. The value `"PUBLISHED"` is never sent.